What should a Claude streaming client do with an `event:` name that its author never planned for? It should cope with it gracefully. A Messages API stream labels each server-sent event with a name and repeats that name as `type` in the JSON data, and an unfamiliar value there isn't necessarily a sign of a corrupt response. The reason lies in Anthropic's versioning policy, under which new event types may be added to the stream.